**Briefing: Claude Tag and Microsoft Teams**

Anthropic announced that Claude Tag is coming to Microsoft Teams. The announcement appears on claude.com at `https://claude.com/form/claude-tag-teams-waitlist`, under the headline "Claude Tag is coming to Microsoft Teams".

The page states the news in one sentence: "Claude Tag launched in Slack, and is now coming to Microsoft Teams." That sentence names two platforms and gives each a different status. Slack is where Claude Tag launched, and the launch is reported in the past tense as a completed event. Microsoft Teams is the platform that Claude Tag is coming to, and Anthropic describes that arrival as still ahead at the time of the announcement.

The order of the platforms follows from the wording. Claude Tag reached Slack first, and Microsoft Teams was announced afterward. An accurate summary of the announcement therefore says that Claude Tag launched in Slack and that Anthropic announced it as coming to Teams.